Connectors in Claude link the assistant to a person's apps and services, so that it can retrieve data from them and take actions inside them. With Linear connected, Claude can create issues; with Slack, it can send messages; with Google Drive, it can search files. Connecting a service gives Claude permission to access, and potentially modify, data in that service according to the permissions of the account used. For that reason, a person should connect only services that they trust and need for their workflows.